**A user hits Stop while my Claude Managed Agents agent is waiting on its advisor. What gets cancelled?**

That depends on where your `user.interrupt` points. In Managed Agents (beta), each consultation with the advisor model runs in a thread named `anthropic.advisor`. An interrupt sent at session level terminates that thread, and no advice is delivered. An interrupt that carries the advisor thread's `session_thread_id` abandons only that one consultation. The field is `sessionThreadId` in Java, `sessionThreadID` in PHP, and `SessionThreadID` in C# and Go.

Losing a consultation is not fatal to the agent. Whether it was interrupted or failed on its own, it never fails the agent's turn: the agent receives a generic notice that the consultation failed and continues.